**Questions and Answers on Claude's Inference Hooks Beta**

*What are inference hooks, and when did they appear?*
Anthropic announced inference hooks on August 5, 2026, as a beta feature. With them, an organization's security tools can check a prompt before it gets to Claude. Anthropic names data loss prevention tools specifically as tools that can now perform this check.

*Which products do the checks apply to?*
Governed prompts in three places are covered: Claude Code, Cowork, and claude.ai. In each of them, a governed prompt waits for a verdict from the organization's AI security server, and that verdict is either allow or deny.

*Are the requests signed?*
Yes. Anthropic states that inference hooks requests are signed.

*Is the behavior on failure fixed?*
No. According to Anthropic, failure handling is configurable.

*Is there a record when a prompt is denied?*
Every denial lands in the compliance Activity Feed. Suppose the security server denies one prompt typed in Cowork and another submitted through Claude Code. Both denials appear in that feed, and the same holds for a governed prompt denied in claude.ai.

*Who decides whether a prompt is allowed?*
The organization's AI security server issues the verdict, and the governed prompt is held until that answer comes back.